**Worked example: from meeting notes to a Wrike project**

A team lead has finished a planning meeting and wants the outcome recorded in Wrike. The Wrike plugin for Claude is meant for this kind of job: its marketplace listing says that users can pull in meeting notes, assign owners and set due dates without switching tools, and that chats can become projects, tasks and timelines that a team can see and execute. The sequence below is illustrative and matches each stage to the plugin's tools by their names.

**1. Check what exists.** The tools for finding and reading work are `search_items`, `get_item_details`, `get_items_children`, `search_spaces` and `get_my_inbox`. Here the lead wants to know whether a related project is already in the workspace and what sits beneath it.

**2. Identify the people.** The notes name three colleagues as owners. The plugin's user tools are `get_users` and `search_users`.

**3. Build the structure.** For new work the plugin offers `create_project_folder_item` and `create_task_item`, which fit a new project with one task for each action in the notes.

**4. Adjust and attach.** One action from the meeting changes a task that was already open, which points to `update_items`. Supporting material points to `add_attachments_to_item`.

**5. Record the discussion.** The comment tools are `get_item_comments`, for reading the comments on an item, and `create_item_comment`, for adding one, such as a summary of the decision.

**6. Look at sign-off.** If part of the plan depends on an approval, the two approval tools are `get_approvals` and `search_approvals`.